The setup version is a number that the Windows install of Anthropic Sandbox Runtime (srt) records on the machine. One release raised it from 2 to 3 because that release keeps write grants on project directories between sessions. Upgrading to it means running `windows-install` once more, with one UAC prompt; the existing install is upgraded in place and nothing has to be uninstalled first. Until that is done, `initialize()` and `checkDependencies()` report that the sandbox was set up by a different release and say to re-run the install, and nothing is granted or run.